Someone maintaining a screenplay feedback tool moved a short "current scene" note from the top of the system prompt to the bottom, hoping the bill would drop. It did not.

Prompt caching on the Claude API lets a request read previously cached input tokens, but a system prompt edit at either position defeats it. Anthropic tested this on October 20, 2026, on Claude Fable 5.1, Claude Opus 5.5, Claude Sonnet 5.5, and Claude Haiku 5.5, using the Messages API, the 5-minute cache, a cache breakpoint on a 20,000-token system prompt, and automatic caching. Adding 25 tokens at the front or the end read nothing and rewrote all 101,000 tokens of the conversation.

The note belongs at the end of the newest user turn, where only the new text was written. A system prompt edit can also get a 400 error when an earlier thinking block is sent back.